Summer interns at an engineering consultancy accept their Claude Enterprise invitations on different days, so a background job polls until each one joins and only then places them on the interns' team. The polling is unnecessary.

The Admin API's add-group-member endpoint returns 404 for anyone who is not yet a member, but invite creation (`POST /v1/organizations/invites`) accepts `rbac_group_ids`, a list of groups assigned when the person accepts. In the Python SDK:

```python
import anthropic

client = anthropic.Anthropic()

invite = client.organization.invites.create(
    email="intern@example.com",
    role="managed",
    rbac_group_ids=["rbac_group_01UvWxYzAbCdEfGhIjKlMn"],
)
print(invite.status)
```

The Enterprise Admin API key needs `write:members`, and a non-empty `rbac_group_ids` also requires `write:rbac_groups`, since groups can grant the permissions of their roles. `role` must be `user` or `managed`. Organizations whose identity provider provisions users automatically (JIT or SCIM) cannot create invites through the API.